Approval for customer-managed encryption keys (CMEK) is enough for the Claude Tag API, a beta limited to Claude Enterprise organizations, to turn down a new plugin or repository in a Bundle, and to refuse a new or updated credential or domain entry. Actual use of CMEK has that effect too, as does a setup where Anthropic cannot exclude it. The Anthropic account team can say which changes remain open. These refusals match those of `cmek_operation_unsupported`, but the `400` response here carries the code `cmek_not_ruled_out`.